Suppose an IP team changes its enforcement posture or its approval matrix and wants its legal tooling to follow. Three routes exist in the claude-for-legal IP Counsel Plugin from Anthropic: asking a skill to record the new position, opening the profile file and editing it by hand, or going through setup again. All three update the same document, the plugin's practice profile, kept at `~/.claude/plugins/config/claude-for-legal/ip-legal/CLAUDE.md`.